A graduate student named Tobias is automating part of his lab's data pipeline. He likes the idea of having Claude take repeated passes at one task, but he has two worries: what restarts the work when a session ends, and whether each new pass wipes out what the previous one did.

The Ralph Loop plugin for Claude handles both. It uses a stop hook, through which it intercepts the session's exit. At that point it automatically feeds the user's prompt back to Claude, so Tobias does not have to re-enter it. Between iterations, the plugin preserves all file modifications and the git history. The scripts changed in one round are therefore still changed when the next round begins, and the record of commits is still in place. The prompt stays the same while the project's files carry forward.